Mei owns her law firm's Claude organization. The Slack admin has just sent her a code, and she needs to turn it into a working link between Slack and Claude.

This is the last part of pairing Claude Tag, which is Claude working in Slack channels on Team and Enterprise plans. Pairing is Owner-only, and Owner status in a different Claude organization doesn't count. On the setup page, under Organization settings › Products › Claude Tag in claude.ai, Mei pastes the code into the `Paste the pairing code` field. When the code is accepted, `Connected to` and her workspace name appear. She then clicks `Pair workspace`.

The code expires 15 minutes after it is generated and works once. Pairing links her Claude organization to Slack, and Claude Tag joins the workspace like a new member with its own profile.